`input_schema` (`inputSchema` in Java and PHP, `InputSchema` in C# and Go) determines whether a custom tool should be made strict on Claude Opus 5.6. Add `strict: true` only where that schema fits the JSON Schema limitations; one of them is that each object sets `additionalProperties: false`. Strict tools bring two more tasks: handling output that fails the schema, and removing schema keywords that are nonstandard.